A beekeeping-supply app ran a swarm-season advice assistant that has now been discontinued for good. The developer searches for a way to remove its configuration and finds no delete call.

Agents in Claude Managed Agents, the persisted objects that hold model, system prompt and tools, have no `delete`. The only end-of-life operation is archiving:

```
POST /v1/agents/{id}/archive
```

Archiving is the terminal lifecycle state. There is no unarchive, and from then on no new session can reference the agent. For the discontinued assistant that is acceptable, provided nothing still starts sessions with its ID. It would be a serious mistake for the app's live order assistant: a production agent must never be archived as routine cleanup, because every new session pointing at it would be blocked with no way to reverse the step. If swarm advice might return next spring under the same agent ID, the agent should be left unarchived.